An engineer fitting out conference rooms wants a Windows PC to run his own routine once it has joined a Zoom call, and another routine when the call finishes. The `onMeetingStatusChanged` example in the Windows Meeting SDK guide of the partner-built Zoom plugin (anthropics/knowledge-work-plugins) handles this with stored callbacks.

On `MEETING_STATUS_INMEETING` the handler calls `onInMeetingCallback()`, and on `MEETING_STATUS_ENDED` it calls `onMeetingEnded()`. Each one is checked for null first, so nothing is called when no callback has been set:

```cpp
case MEETING_STATUS_INMEETING:
    std::cout << "[MEETING] Status: IN MEETING" << std::endl;
    if (onInMeetingCallback) {
        onInMeetingCallback();  // Trigger custom logic
    }
    break;
case MEETING_STATUS_ENDED:
    std::cout << "[MEETING] Status: ENDED (Reason: " << iResult << ")" << std::endl;
    if (onMeetingEnded) {
        onMeetingEnded();  // Trigger custom logic
    }
    break;
```

The engineer puts his join routine behind the first callback and his wrap-up routine behind the second. The example's other status cases only log.